**Q: I just worked through a multi-step task with Claude. If I say "turn this into a skill", I'll have to describe the whole workflow again from scratch, won't I?**

No. Under the `skill-creator` skill from anthropics/claude-plugins-official, Claude should mine the conversation before questioning you. Its "Capture Intent" step covers the case where the current conversation already contains a workflow to capture, and tells Claude to extract answers from the conversation history first: the tools used, the sequence of steps, the corrections you made, and the input/output formats observed.

You still have a part to play. You may need to fill gaps that the history doesn't cover, and you should confirm what Claude has gathered before it proceeds to the next step.